Claude in Microsoft Foundry gained a hosting option when it became generally available. Inference, meaning the running of the model to produce responses, can now take place on Azure infrastructure in a US data zone. Anthropic operates that inference, even though the infrastructure is Azure's. Anthropic describes the option as new with general availability.